**Fallback triggers on the Claude API, by kind of decline**

Fallback means getting an answer from another model after a declined Claude API request. One kind of decline sets it off.

| Kind of decline | Response | Fallback |
| --- | --- | --- |
| Safety classifier | 200, `stop_reason: "refusal"` | Yes |
| Claude's own words | 200, ordinary text | No |
| Input or copyright validation | 400 | No |
| Rate limit, overload, or server error | 429, 529, or 500 | No |

The "Yes" has a limit: server-side fallback doesn't retry a classifier refusal that falls in an excluded category.